`display: "updates"` and `display: "summarized"` are the two `thinking.display` values that make Claude Fable 5.2's between-tool-call progress updates visible. The first returns a short summary of each update; it is in beta and needs the `thinking-display-updates-2026-08-18` header. The second returns the updates together with summarized reasoning. Setting either one is only half the job, because the updates come back in `thinking` blocks: the client also has to render the non-empty `thinking` blocks that appear between tool calls.